**Q: Once we've patched the bugs from an LLM scan, does any of that work carry over to the next scan?**

Yes. Anthropic's guide "Using LLMs to secure source code" describes patching as the step that closes its find-and-fix loop, the repeating cycle of discovery, verification, triage and patching. Besides fixing the vulnerabilities, this step helps improve the threat model, which decides what counts as a vulnerability in your system. Verified findings can prompt updates to trust boundaries or to the components that need more scrutiny. Past findings are also fed into the next scan's context. According to Anthropic, each cycle hardens the codebase and makes the next scan better informed.